`"default"` is a Claude Agent SDK permission mode, set through `permission_mode` in Python or `permissionMode` in TypeScript. In this mode, a tool call that needs approval and is not covered by an allow rule triggers your `canUseTool` callback, the tool approval callback that your application supplies. If there is no callback, the call is denied. The mode is intended for interactive applications, which pair it with the callback to surface approval prompts.

```python
options = ClaudeAgentOptions(permission_mode="default")
```